The host api.circle.com is what the Circle Skills plugin reaches through its included connection. On the plugin's page in the Claude marketplace, that connection is labelled simply "Circle" and described with the words "Connects to api.circle.com". It ships in the same package as the plugin's skills for USDC payments, cross-chain transfers, wallets and smart contracts.